`oauth.autoConnect`, the Claude Desktop on 3P setting that signs people in to a managed MCP server without a Connect press, depends on other keys in the same `managedMcpServers` entry. It requires `clientId`, a `scope` that includes `openid` (unless `authFlow` is `broker`), and either `tenantId`, one `authorizationServer`, or `authorizationUrl` with `tokenUrl`. An entry that falls short of this is not loaded.

```json
"oauth": {
  "clientId": "<client-id>",
  "scope": "openid <other-scopes>",
  "authorizationServer": ["<issuer-url>"],
  "autoConnect": true
}
```